"Find your team's repeats" is an exercise in Claude Academy's course "Building effective human-agent teams" for spotting where single-player AI (each person using AI alone) duplicates work. List three questions your team asks most weeks, paste them into this prompt, and keep the answer for the course's last lesson.

```
I lead a team of [number] people and today we each use AI on our own. Here are three questions that come up on our team most weeks: [paste your list].

For each one, ask me who else on the team probably asks it too, then describe what goes wrong when our answers differ. Finally, say what would change if one shared AI agent like you answered it once where everyone could see it. Keep it to a short table.
```